Stripe is a company that builds financial infrastructure for the internet and powers payments for millions of businesses worldwide. Inside the company, a developer infrastructure team led by Scott MacVicar works to give Stripe engineers the most productive experience of their careers through tooling and platform capabilities. According to Anthropic's customer case study, that team ran Stripe's rollout of Claude Code, Anthropic's command-line coding assistant.